A user of the TRES Finance plugin who hits a bug or an MCP issue, wants a feature or a new skill, sees a way to improve a skill, or has positive feedback can send it without leaving Claude Code. A dedicated skill helps shape the message into something clear and actionable, then stores it through the TRES MCP for the team's review. That skill is `tres-request-skill-update`.